To find out what a listed spend limit covers, read a nested object whose `type` tag names the variant and whose identifier points to the specific target. With `{"type": "user", "user_id": "user_01WxYzAbCdEfGhJkMnPqRsTu"}`, the tag is `user` and the identifier is in `user_id`. Other variants hold the identifier for their own kind of target. In List Spend Limits, the Claude API's beta endpoint at `GET /v1/organizations/spend_limits`, this tagged union is the `scope` field.